A federation rule applies only when the verified JSON Web Token (JWT) meets the rule's conditions, and passing one check is not enough if several are filled in: every populated matcher has to succeed. The available matchers are `audience`, `claims`, `condition` and `subject_prefix`. In the Anthropic Terraform provider's `anthropic_federation_rules` data source, they are grouped under each item's `match` attribute.